**Q: I'm seeing `tool_progress` messages whose `tool_name` isn't any tool I have, and the ID starts with `hook-`. My UI can't find the parent call either. What are these?**

They are heartbeats for hooks. Version 0.3.323 of the Claude Agent SDK for TypeScript added the periodic `tool_progress` heartbeat while a turn waits on long-running hooks. The fields read differently from those of an ordinary tool call. `tool_name` holds the hook event, `tool_use_id` begins with `hook-`, and `parent_tool_use_id` may name no tool call. That last point explains your failed lookup. Have your UI check for the `hook-` prefix, label the message with the hook event from `tool_name`, and tolerate a `parent_tool_use_id` that matches no call.